A product team may dislike showing Claude's reasoning in its interface while having no complaint about speed or cost. That is a presentation problem, so it does not call for turning off thinking, which makes Claude answer with no reasoning first. The thinking configuration on Claude Platform has a field for exactly this need. To hide thinking text from users, the developer sets `display` to `"omitted"`.